`path_prefix` and `depth` are the filters on ListMemories in Claude Managed Agents (beta). They narrow the listing of a memory store, the persistent container whose text documents are called memories. The endpoint is:

```
GET /v1/memory_stores/{memory_store_id}/memories
```

Its return type is `Memory | MemoryPrefix`, so an item in the result may be of either type. Code that walks the result has to handle a `MemoryPrefix` as well as a `Memory`.